A school district's transport office has an agent check 140 bus route files for timing conflicts, with the files divided among helpers. The developer worries about two outcomes: one broken helper sinking the entire job, or a tidy report that silently skips a route.

Both are handled in the system prompt. In Claude Managed Agents (beta), the agent writes each dynamic workflow, the plan for a run across many agents, from what its prompt says. The contract-review wording is "One agent failing must not fail the run. List a contract whose agent failed as not covered." Adapted to this domain:

```text
One agent failing must not fail the run. List a route whose agent failed as not covered.
```

The first sentence asks for a run that carries on past a failure. The second makes the gap visible, so staff can see which routes still need checking.